# Reading `stop_details` and `stop_reason`: a reference for Resumable Messages

Two fields of a Messages API response answer two separate questions when Resumable Messages (beta, header `resumption-2026-10-08`) are enabled. The feature pauses a long assistant turn and returns a token so that another request can continue it. `stop_details` tells the client whether to send another request, and `stop_reason` tells it what to do once no further request is due.

The first check is for a token. While `stop_details.resumption` has the type `available`, the turn can be resumed. Without such a token, the client stops resuming. At stops such as `end_turn` or `tool_use`, the `resumption` field is missing altogether, so code must not assume that it exists.

The second check is the reason for the stop:

| Last response | Action |
| --- | --- |
| A value such as `end_turn` | The turn is over. Add the response's `content` to the `assistant` message that holds the rest of the turn, then send the next `user` message with no token. |
| `tool_use` | Apply the handling specific to this stop reason. |
| `refusal` | Apply the handling specific to this stop reason, and never run the response's tool calls. |
| `model_context_window_exceeded` | Apply the handling specific to this stop reason. |
| `max_tokens`, `server_timeout`, `pause_turn` | Apply the handling specific to each stop reason. |

The three values in the last row are also the stops at which the API can pause a turn. Seeing one of them doesn't prove that a token came back, which is why the token check comes first.

One rare case overrides the first row. With `schema_enforcement_failed`, the client discards the response instead of adding it to the `assistant` message, and it doesn't run the tool calls in that response.